**Reading requests to increase a spend limit**

Requests to raise a spend limit have a path of their own, `/v1/organizations/spend_limit_increase_requests`, which is not placed below `spend_limits`. A GET on it gives `BetaSpendLimitIncreaseRequestsPageCursor`; appending `/{spend_limit_increase_request_id}` gives one `BetaSpendLimitIncreaseRequest`. The Anthropic TypeScript SDK does nest them, exposing the beta methods `list` and `retrieve` on `client.beta.organization.spendLimits.increaseRequests`.

```ts
// GET /v1/organizations/spend_limit_increase_requests
client.beta.organization.spendLimits.increaseRequests.list({ ...params })
// GET /v1/organizations/spend_limit_increase_requests/{spend_limit_increase_request_id}
client.beta.organization.spendLimits.increaseRequests.retrieve(spendLimitIncreaseRequestID)
```